The Lake Tahoe lead cables that the Tahoe Lead Removal Project set out to have removed were decommissioned telecommunications lines, about six miles of them, running through the lake. They were originally laid in 1955 and had gone unused since the 1980s. Anthropic's case study on the project describes them as a complex environmental and regulatory puzzle, one made harder by a lawsuit filed in 2021.